**`messages.N.output_config: Extra inputs are not permitted`: cause and remedy**

This message accompanies a 400 response to a per-message effort request (Claude API beta) that was sent without the `mid-conversation-output-config-2026-07-01` beta header. `N` stands for the index that the effort `system` message has in `messages`. Sending the header resolves it. The Amazon Bedrock InvokeModel API (`bedrock-runtime`) differs: there the value is placed in the request body, in the `anthropic_beta` array.

```json
{"anthropic_beta": ["mid-conversation-output-config-2026-07-01"]}
```